Text that a Ruby program already holds in a variable can go to the Claude Files API without being written to disk first. Give it a name such as `notes.txt` and a content type such as `text/plain`, and hand the bundle to `client.files.upload` (Anthropic Ruby SDK 1.64.0 or later, no beta header). The class that bundles these three things is `Anthropic::FilePart`.

```ruby
content = "Meeting moved to Tuesday."
part = Anthropic::FilePart.new(content, filename: "notes.txt", content_type: "text/plain")
client.files.upload(file: part)
```